**Upfront task specification for Claude Sonnet 5 coding agents**

Upfront task specification means placing the task, the intent behind it and the relevant constraints in the opening human message. With Claude Sonnet 5 in a coding product, a description that is clear, accurate and well specified from the start can help maximize the model's autonomy and intelligence, and it can help minimize the extra tokens used after later user turns. The practice is especially important when a product limits how many interactions it requires from users. Vague prompts filled in gradually over several turns tend to be relatively less token-efficient and sometimes perform worse.